**`thinking-binding-controls-2026-08-01` with `"error"` in automated tests**

The Claude API beta header `thinking-binding-controls-2026-08-01`, paired with the setting below on every request, turns any change your code makes before a thinking block into a 400 error that fails the build. It applies to models with preserved thinking, such as `claude-fable-5-2`. Run your real sessions this way, and choose ones that compact, add tools late, change instructions, switch models, or resume. Plain turns never reach the code responsible for such changes.

```json
{
  "thinking": {
    "type": "adaptive",
    "block_binding": {
      "prefix_mismatch_behavior": "error"
    }
  }
}
```